"Additional features" is a heading in the sample REST API prompt of Anthropic's guide "Scaling agentic coding across your organization". Under it the prompt asks Claude Code for environment-based configuration (development, staging, production), request/response logging middleware, and a health check endpoint. It also requests API versioning support, pagination for user listing endpoints, and basic search for admin user management. Two of the items come with paths, the first for the health check and the second for versioning:

```
GET /api/health
/api/v1/...
```